**Capping a runaway agent task**

Three outcomes end a task early and score it as wrong in this Python Claude API loop: running past the deadline, hitting the output token limit, and a refusal.

```python
try:
    m, marks = timed_stream(
        **cfg.kwargs(),
        max_tokens=MAX_TOKENS,
        system=system,
        tools=tools,
        messages=messages,
        deadline=deadline,
    )
except TimeoutError:
    break
...
if m.stop_reason in ("max_tokens", "refusal"):
    break
```

`deadline` is the start time plus `TIME_LIMIT`, and `timed_stream` is a notebook helper. A turn cap also limits the number of calls, and when one call remains, a last-call message is added to each tool result. These stops belong to `run_task()` in the Claude Cookbook's latency optimization guide.